Someone who runs webinars and wants to handle events, sessions and attendees directly from Claude can use the Livestorm plugin. The Claude marketplace presents it under the line "Manage and analyze your webinars from Claude", and its entry sits at the address claude.com/marketplace/plugins/livestorm. The plugin's scope is the user's own Livestorm events, the sessions held within them, and the people who attend.